Holding a role in a workspace doesn't guarantee that a Developer API key can make every Claude API call there. The key owner's role in the workspace named in the `anthropic-workspace-id` header has to allow the specific request, and the Workspace Billing and Workspace User roles don't allow Messages requests. A call that the role doesn't permit fails with a 403 `permission_error`, carrying a message such as `The account linked to this API key does not have permission for this endpoint.`